The config template for a genealogy site's family-history writer fills two SPIRE Server settings from one variable, on the belief that workload names and the key-publishing address must use the same host. The infrastructure team has now assigned the key service its own subdomain, and the template cannot express that.

Splitting the variable is safe. Under Claude Platform's Workload Identity Federation, the two values do separate jobs and need not share a hostname. The trust domain scopes the `sub` claim of the JWT-SVID, the signed token that SPIRE issues to a workload. The issuer URL is where Anthropic fetches signing keys. A `server.conf` can hold both:

```text
server {
    trust_domain         = "prod.example.com"
    jwt_issuer           = "https://oidc-discovery.prod.example.com"
    # ...
}
```

What `jwt_issuer` must match is the OIDC Discovery Provider's public URL and the federation issuer registered with Anthropic.